To run the tools `list_whiteboards` and `get_a_whiteboard` on Zoom Whiteboard MCP with user OAuth, an app needs the right scopes, which are the permissions granted to its token. According to the Zoom plugin, a partner-built Claude plugin in anthropics/knowledge-work-plugins, the scope set required for this includes two read scopes:

```text
whiteboard:read:list_whiteboards
whiteboard:read:whiteboard
```

MCP in the product name is short for Model Context Protocol.